Finding the plugin endpoints on an Anthropic SDK client means looking for one word, spelled to suit the language. A Go or C# developer capitalizes it as `client.Organization`. Someone writing Java or Rust calls it as a method, `client.organization()`. PHP code reaches it with `$client->organization`, and the default form, used in Python, is `client.organization`. At a terminal, the `ant` CLI offers `ant organization`. All of these lead to the Claude Enterprise Plugins API. To run Anthropic's sample code, place the Enterprise Admin API key in the `ANTHROPIC_API_KEY` environment variable.